Getting permission to install the Salesforce in Claude plugin starts on the Salesforce side, with a form. An admin on the organization's Salesforce account submits it, receives an acceptance email that links to a Salesforce help article, and works through the setup instructions provided. The form is reached through AgentExchange. This request is the first setup step for the plugin, a beta on paid Claude plans for organizations that Salesforce approves.